Hana designs software for a logistics firm. Her dispatchers want two things from the tool that links their AI assistant to shipment data: an interactive panel to work in, and jobs that keep running for a long time. She wonders whether features like these have an official place in the standard, or whether they would mean altering its foundations.

They have an official place. In the fifth spec release of the Model Context Protocol (MCP), announced in Anthropic's Claude changelog on July 28, 2026, MCP Apps and Tasks ship under a versioned extensions framework. The changelog lists this change as "Standardized extensions" and describes the framework as a formal path for adding things like interactive UIs and long-running work without changing the core protocol. Both of the dispatchers' requests match those examples, so Hana can look to extensions while the MCP core stays as it is.